**Change ticket: move the staging MCP tunnel from chart 1.x to 2.1.0**

*Scope.* One Kubernetes release of Anthropic's MCP tunnel Helm chart, for MCP tunnels on Claude Platform (research preview). The release uses programmatic access, meaning that the chart's setup component authenticates through Workload Identity Federation.

*Edit before upgrading.* Since chart 2.0.0 the tunnel ID lives at `tunnel.id`. Copy the `tnl_...` value there in `values.yaml` and delete `api.wif.tunnelId`.

*Console change.* The federation rule is scoped to `org:manage_tunnels`. Update it to `workspace:manage_tunnels`.

*Risk raised in review: what if nobody fills in `tunnel.id`?* This is safe. Whenever the setup component runs again, it picks up the tunnel ID already held in the `mcp-tunnel` Secret. We set the key anyway so that `values.yaml` describes the release accurately.

*Out of scope: token rotation.* An ordinary `helm upgrade` leaves the setup component idle; it runs on an upgrade only when forced. The follow-up ticket increments `tunnel.tokenVersion` in `values.yaml` and runs:

```bash
helm upgrade mcp-tunnel \
  oci://us-docker.pkg.dev/anthropic-public-registry/charts/mcp-tunnel \
  --version 2.1.0 \
  -n mcp-tunnel \
  -f values.yaml \
  --set setup.force=true
```

This ticket uses the same command without its last flag.

*Acceptance test.* Exercise the full path from Anthropic's side by using one tunneled server URL in a Messages API request or a Managed Agent session. If it fails, attach the output of `kubectl -n mcp-tunnel logs deploy/mcp-tunnel -c mcp-proxy` to this ticket, along with the output of the same command run with `-c cloudflared`.